**Java: swap the imports, keep the builder chain**

To keep a beta header on a Java model listing after moving to Claude API version `2026-10-21`, the chain `ModelListParams.builder().addBeta(beta).build()` can stay word for word. What changes is where the class comes from. The non-beta `ModelListParams` and `ModelRetrieveParams` in `com.anthropic.models.models` no longer offer `betas()`, and `addBeta` and `betas` are gone from their builders. Replace `client.models().list(...)` with `client.beta().models().list(...)`, then import `ModelListParams` and the result type `ModelListPage` from `com.anthropic.models.beta.models`.